**Breaking Claude cost out by a tag such as a cost code**

Spend can be split by a claude.ai Project tag like `cost_code`, on top of the five regular dimensions. A request may hold five tags in total across two tag kinds, dropping to one when `time_bucket_width` is "1h" or "1m". Neither `group_by[]=rbac_group_id` nor the `rbac_group_ids[]` filter can accompany a tag. Expect a 400 if the API key belongs to a parent organization or the organization can't use these tags. The two forms, `tags.claude_project[<key>]` and `tags.claude_apps[<key>]`, go in `group_by[]` on the Claude API's beta Get Cost By Dimension endpoint, `GET /v1/organizations/analytics/cost`.